**Tracking down a model ID typo or an outdated Claude Code version**

A misspelled model ID may sit in any of the places Claude Code lets you set a model, in an alias variable, or in a subagent's model setting, and it should be corrected wherever it lives. A correctly spelled ID for a model newer than your Claude Code version needs `claude update` instead. Both cases surface through the `[claude-code:unrecognized_model]` line, whose `query_source` value begins with `agent:` when a subagent made the request.